"SDK Logs & Troubleshooting", a reference file in the partner-built Zoom plugin for Claude, names two channels for Zoom developer help among its resources. Developer support is at https://devsupport.zoom.us/, and the developer forum is at https://devforum.zoom.us/. The same file describes the first as the place to open a support ticket and the second as the place to post, when help is needed with logs and tracking IDs.